`thread.send()` called with no messages resumes an unfinished reply on a message thread (beta) in the Anthropic Python SDK. Replies can stop before they are complete when `resumption` is enabled with the `resumption-2026-10-08` beta. If it was `thread.tool_runner()` that stopped there, call that method again instead. A runner made by `client.beta.messages.tool_runner()` cannot be resumed like this, as it doesn't expose its thread.

```python
reply = thread.send({"role": "user", "content": "Write a long report."})
# the reply stopped before it was complete
reply = thread.send()
```